**`items.capabilities.thinking.types.enabled`**

`items.capabilities.thinking.types.enabled` is a nested attribute of the `anthropic_models` data source in the Anthropic Terraform provider. It reports whether a model accepts thinking with type 'enabled'. That type means extended thinking with a `budget_tokens` value set by the caller. Like the other thinking type attributes, it holds one read-only Boolean, `supported`, for each model returned in `items`.

```text
items.capabilities.thinking.types.enabled.supported   (Boolean)
```